**`ant beta:sessions connect` compared with confirming in code**

`ant beta:sessions connect` connects to a Claude Managed Agents (beta) session from your terminal and displays the tool call that is waiting for approval. Once you allow or deny it, the command sends the `user.tool_confirmation` event. That is the same event an application would otherwise send in code, which makes the command the interactive route to the same result.